Following values over time, comparing amounts and showing the parts that make up a total are three different jobs, and one Claude marketplace plugin lists a graph type for each. Stacked bars handle the makeup of a total, bars handle the comparison, and lines handle change over time, with a goal, a normal range and notes. Pagespool offers all three in its plugin Graph Maker.